**Q: I'm new to this. If my login expires overnight, does my scheduled task just fail? And what if it's only a connector that got signed out?**

Claude Desktop on third-party (3P) treats those two cases differently.

If your deployment has users sign in to a gateway, inference provider, or bootstrap server, scheduled runs wait while that sign-in has expired. The app notifies you to sign in again, and the runs start after you do.

A signed-out connector doesn't hold the run back. The run continues without that connector, and its notification reads **Reconnect** or **Couldn't use**, followed by the connector's name. Check for that wording, because it means that the run went ahead with the connector unavailable.